Normally, Claude Code and the Claude Agent SDK honor the profile resolution of `ant`, Anthropic's command-line tool, including OAuth profiles stored by `ant auth login`. One setup breaks that agreement, and it has two parts: a particular variable is set, and the directory it names has its own profile, called `claude-code-` plus eight characters. The variable to check is `CLAUDE_CONFIG_DIR`. Setting it isn't sufficient to trigger the exception if the directory has no such profile.